Atlassian's Rovo MCP Server, which connects Claude to Jira, Confluence and other Atlassian apps, applies two rules to all of its activity. Each action runs with the existing Atlassian permissions of the user. Each tool call is also recorded in the audit log of the user's organization. Both rules are stated without exception in the Atlassian listing in the Claude marketplace.